When a connector runs on an employee's own login, a role change or a departure breaks it, often at the worst time. Revoking that access has a cost too: the employee loses every other thing the login lets them do. To avoid both problems, the custom-connector skill in Anthropic's Claude for Manufacturing plugin rules out personal logins entirely and has connectors use a dedicated integration user instead.